When the default of two retries doesn't suit a .NET application that calls the Claude API, the Anthropic C# SDK accepts a custom number at two scopes. One request can get its own count, leaving the original client unchanged (`parameters` holds the `MessageCreateParams`):

```csharp
var message = await client
    .WithOptions(options => options with { MaxRetries = 3 })
    .Messages.Create(parameters);
```

The whole client can get the count at construction:

```csharp
AnthropicClient client = new() { MaxRetries = 3 };
```

Both forms assign the same property, `MaxRetries`.